**Q: A colleague's `claude -p` run on Windows printed only "Failed to resume session: EBADF: bad file descriptor, read". Mine gives a whole paragraph about security software. Different problems?**

That wording matches the same failure on an older release. Before Claude Code v2.1.282, the Windows EBADF transcript read failure came with no explanation. `claude --resume <session-id>` ended at `Failed to resume session <session-id>`, and a `-p` run printed only the system error text, like the line your colleague saw.

From v2.1.282, the failure line is followed by `Windows reported an error (EBADF) when Claude Code read this session's transcript file`, with likely causes. The suggested fix is to exclude the transcript folder, `%USERPROFILE%\.claude\projects` by default, from software that intercepts file reads, then resume again.